`anthropic-version: 2026-10-21` is an example of the version header that curl needs on every request to Anthropic's Admin API. It goes alongside the credential and doesn't replace it. The credential can be an API key, such as an Admin API key (`sk-ant-admin...`), in `x-api-key` or `authorization: Bearer`, or an `org:admin` OAuth token in `authorization: Bearer`.

```bash
curl https://api.anthropic.com/v1/organizations/users \
  -H "x-api-key: $ANTHROPIC_API_KEY" \
  -H "anthropic-version: 2026-10-21"
```